A high school debate coach is planning his own travel to a tournament. A colleague has shared her trip with him, and he has several questions: which day is cheapest to fly, what hotels cost right now, and whether her flight has any seats left.

The SlickTrip plugin for Claude covers each of these. It searches flights and hotels with live prices. It shows the cheapest days for a route on a calendar. It looks up which seats are still open on a specific flight, and it can read a trip that someone shared with the user.

After connecting a free SlickTrip account, the coach can work inside Claude: read the colleague's trip, check the open seats on her flight, compare days on the route's calendar, and search hotels at current prices.